An IT administrator is writing a short onboarding note and wants one rule for whose name appears on the work Claude does in Slack. Her draft says "shared chats are Claude, private chats are you," which is close but incomplete.

For Claude Tag, Claude working in Slack on Team and Enterprise plans, channels and group direct messages (DMs) are the shared, service-identity surface, where Claude Tag acts with its own service accounts. One-to-one DMs are personal and run on the member's connected Claude account.

Her note needs two exceptions. First, when a member's own connectors serve their request in a channel or group DM, that work runs with the member's permissions and under the member's name. Second, a one-to-one DM from someone who hasn't connected a Claude account runs as Claude Tag. That option is available for a limited time and excludes Slack guests.